While reviewing Claude API spend for an elevator-maintenance log summarizer, an engineer finds that one promising lever is not available on the platform the project runs on. His instinct is to delete the row and move on.

A cost-optimization report keeps it. The "Levers skipped" section records every lever that was considered and left out, with the reason, and it explicitly includes those dropped for platform availability. The unavailable lever sits beside entries skipped on their merits. For example, tool search with `defer_loading` is skipped when tool schemas total under roughly 10K tokens, where the search step is overhead, and the Batch API is skipped when a user is waiting on the response.

Recording the reasons means that a later reader does not argue those choices again. The platform itself is named among the report's opening assumptions.